**Q: Our team liked Anthropic's Email Agent Demo and its one-click actions. I assume we can put it on a shared server so all of us can log in?**

No. The Email Agent Demo, which contains the action-creator skill, is a demonstration email client from Anthropic powered by Claude and the Claude Code SDK, and it is intended for local development only. Its README says it should not be deployed to production or used at scale, and that it should only be run locally on your personal machine. The security warning gives three points: the app stores email credentials in plain text environment variables, it has no authentication or multi-user support, and it is not designed for production security standards.